# Questions and Answers: iOS Versions in the Zoom Plugin's video-sdk Skill

**Where does this guidance live?**
It is in `partner-built/zoom-plugin/skills/video-sdk/ios/references/versioning-and-compatibility.md` in the anthropics/knowledge-work-plugins repository. The file belongs to the Zoom plugin, a Claude plugin that helps plan, build and debug Zoom integrations.

**Which Zoom Video SDK package for iOS does it record?**
The recorded package is `zoom-video-sdk-iOS-2.5.0.zip`. Its internal version file gives the fuller string `v2.5.0(33006)`.

**What should be rechecked when the SDK is upgraded?**
Two things, in the reference's advice: the Swift/ObjC bridge, which connects Swift and Objective-C code, and the framework embedding settings, which control how the SDK framework is embedded in the app.

**When is an audit of deprecated APIs called for?**
The reference ties that audit to moves between minor or major versions. A team leaving 2.5.0 for a different minor or major version would go through the deprecated APIs in the iOS reference, in addition to rechecking the bridge and embedding settings.

**Does the backend have to be considered too?**
Yes. The compatibility notes advise that backend token claims, the fields carried in tokens the server issues, stay aligned with the iOS SDK on one release train, or line of releases.

**Are there known inconsistencies between packages?**
The reference flags one in the copyright footer, which differs across packages. The iOS bundle's footer includes 2025.